**Worked example: one user's Claude Enterprise activation credits**

On June 2, 2026, Anthropic's Claude changelog announced per-seat activation credits worth $1,000 in usage for each eligible new Claude Code and Claude Cowork user on a usage-based Claude Enterprise plan. This example follows a hypothetical eligible engineer, Priya, whose company has such a plan.

1. **Before the first message.** Priya has never used Claude Code or Claude Cowork on a Claude Enterprise plan. That history matters, since the credits were offered only to users with no prior Enterprise use of either product. Her colleague Tomas, who had already used Claude Cowork on the company's Enterprise plan, would not meet the condition.

2. **The trigger.** On June 10, 2026, Priya sends her first Claude Code message and gets $1,000 in usage credits. A first Claude Cowork message would have had the same effect.

3. **Spending.** Her Claude Code and Cowork usage draws on the credits first, ahead of metered billing, the plan's ordinary charging for usage. The credits pay only for Priya's own usage of those two products, so they cannot cover what Tomas uses.

4. **The clock.** The credits were set to expire 90 days after they were issued. If Priya's were issued on June 10, the 90 days would end on September 8, 2026.

5. **Running out.** Should Priya use up the full $1,000 before expiry, her further usage bills as normal.

Terms applied to the promotion.